Claude Code connects on its own to a newly added Model Context Protocol (MCP) server once it is restarted. The order of actions that leads there begins with ending any session currently open and finishes with launching Claude Code again. Between the stop and the restart, the server is registered by giving its name and its start command to `claude mcp add`, as in `claude mcp add documents uv run main.py`.